An open workflow run blocks the request for its dynamic workflow in Claude Managed Agents (beta). The workflow is the plan the agent wrote for the run, and it can be requested only after the run ends, which `workflow_run.status_ended` reports. The default is to wait for that. Three exceptions make waiting a poor choice: the run is paused, its state is unclear, or it could run for hours. A change made in those cases is described as an inference from the run's events and threads.